A developer at a freight brokerage forwards dispatcher notes to an agent running on AWS. After each send she writes her own outgoing payload to a log and treats that copy as the record of what the agent received. She would prefer a record that comes from the service.

The reply to the call provides one. The Send Events endpoint for Managed Agents sessions on Amazon Bedrock, a beta API, is `POST /anthropic/v1/sessions/{session_id}/events`. It returns a `BetaManagedAgentsSendBedrockSessionEvents` object describing the events that were successfully sent to the session. That object has a `data` field, an array of `BetaManagedAgentsBedrockInputEvent` objects with the sent events inside.

She should parse the response body, loop over `data`, and log those entries in place of her request copy. The body always wraps the events this way, so her code reads `data` as a list even after sending a single message.